The sourcing rule of `launch-your-agent`, a Claude Code skill that interviews a technical founder and helps build an agent on Claude Managed Agents, governs which examples the skill may offer. Only officially grounded examples go in the interview menu. CLAUDE.md in the anthropics/launch-your-agent repository sends the project's own ideas elsewhere: to §5 of the examples bank (`examples-bank.md`), which is the other-ideas backlog.